The secret of a new Compliance Access Key begins with `sk-ant-api01-` and is displayed in full only once, right after the key is created. Copy it into your secrets manager at that moment. To let the shell samples for Claude's Compliance API read the key, set it as an environment variable:

```bash
export ANTHROPIC_COMPLIANCE_ACCESS_KEY=sk-ant-api01-...
```